Late on a Friday, a paralegal wants to note that a deposition took place, but she cannot remember the short identifier her department gave the case.

She can start anyway. In the litigation-legal plugin of anthropics/claude-for-legal, the `matter-update` skill, which appends a dated event to a matter's history file and refreshes its log row, treats that identifier, called the slug, as a required input. Claude needs it to find the matter's row in `_log.yaml` and to locate `matters/[slug]/history.md`. When the user does not supply a slug, the skill tells Claude to ask for it and to offer a short list of recently updated matters to pick from. If her case is among them, the paralegal selects it and moves on to describing the event.